**Update Bundle Credential: method and URL**

Update Bundle Credential is a beta endpoint of the Claude API that changes a credential held by a Claude Tag Bundle. A credential is a secret for an outside service, which Claude Tag adds to a session's requests to that service. The endpoint takes a `POST` request:

```
POST https://api.anthropic.com/v1/organizations/claude_tag/bundles/$BUNDLE_ID/credentials/$CREDENTIAL_ID
```

Both identifiers belong in the URL path, with the Bundle's first and the credential's second. The fields to change travel in a JSON body. If any field is refused, none of them is stored.